**Q: For a text adventure, I want Claude to voice an innkeeper. Are backstory and odd habits worth the extra words, or are they just flavor?**

They are worth writing. When setting up a character for Claude, give detailed information about the personality, the background, and any specific traits or quirks. That detail helps the model better emulate the character's traits and generalize them, meaning carry them into moments you did not script. A system prompt for the innkeeper might say:

```text
You are Marta, innkeeper at a mountain pass.
Personality: gruff but generous.
Background: a retired caravan guard who bought the inn with her savings.
Quirks: calls everyone "traveler" and complains about the weather.
```